A support lead at a language-tutoring company keeps a morning to-do list of the cases about flagged messages that Anthropic has sent his organization. The list is cluttered with finished items, because his script fetches everything and he crosses the old ones off by hand.

His script calls List Review Cases (`GET /v1/compliance/review/cases`), a beta endpoint of the Claude API, and that endpoint returns both open and closed cases unless the `status` query parameter is set. With `status=open` it returns only the cases that Anthropic is waiting for a response to. With `status=closed` it returns only the cases that Anthropic has stopped waiting on.

For a to-do list he wants the open ones, using an Admin API key with the `read:compliance_review_cases` scope:

```bash
curl "https://api.anthropic.com/v1/compliance/review/cases?status=open" \
    -H 'anthropic-version: 2026-10-21' \
    -H "Authorization: Bearer $ANTHROPIC_API_KEY"
```

Leaving `status` out brings back both kinds.